**`summary`, `tests_run` and `reviewed_paths`**

`summary`, `tests_run` and `reviewed_paths` are fields on a `patch_written` unit in `patches.json`, the fix record of the Claude Security plugin for Claude Code. `summary` is one line stating the root cause and what the change does. `tests_run` holds the test commands of the verifier (the agent that checks the fix) verbatim, or "none possible: …". `reviewed_paths` holds the verifier's `REVIEWED_PATHS` in name-status form.

```json
"tests_run": "python -m pytest tests/ -q (41 passed)",
"reviewed_paths": ["M src/export.py"]
```